**We're moving a Claude Managed Agents agent from `always_ask` to `auto`. My plan is to delete the approval handler from our TypeScript client in the same PR. Fine?**

Keep the handler. Under `permission_policy: { type: "auto" }`, a call can end up with no determination. That call reaches the event stream with `evaluated_permission: "ask"` and pauses for your decision, exactly as calls under `always_ask` do. With the handler gone, nothing would answer it and the session would be left waiting on your client.

The code you already have still applies: when a tool event has `event.evaluated_permission === "ask"`, send a `user.tool_confirmation` with `tool_use_id: event.id` and a `result` of `"allow"` or `"deny"` through `client.beta.sessions.events.send`. Answer `deny` if the run is unattended, and never allow every paused call.